Onboarding a new restaurant to a menu-writing app takes two steps: check which house-style packages have been uploaded so far, then upload one for the newcomer. The developer went looking for two different URLs and found only one.

One URL is correct. In Claude Platform's Skills API, these packages are skills, sets of instructions that an agent built with Claude Managed Agents can draw on. The collection path `/v1/skills` accepts two methods, and the method picks the operation:

```
GET  /v1/skills    List Skills
POST /v1/skills    Create Skill
```

The onboarding script sends `GET` first to see the existing skills, then `POST` for the new restaurant. When a restaurant that already has a skill changes its style, the call is a different one: `POST /v1/skills/{id}/versions` adds a version to the existing skill.